`kubectl -n mcp-tunnel logs` begins every Helm log command for checking a Claude Enterprise MCP tunnel. The rest follows one pattern, in which `<container>` is `tunnel-client` or `mcp-proxy`:

```bash
kubectl -n mcp-tunnel logs -l app.kubernetes.io/component=gateway -c <container> --prefix --tail=-1
```

Unless a step says otherwise, Helm commands use `values.yaml` and the name `mcp-tunnel`. An install with another name puts that name in place of `mcp-tunnel` in each step and command, including those on linked pages. A research preview tunnel needs release 3.0.0 or later for these commands to apply.